Before choosing where to run Claude, the founder of a language-school scheduling service lists one requirement: the model must be able to check dozens of teachers' calendars in a single script rather than pausing after each lookup. Does that narrow the choice of platform?

It leaves four options. The capability is programmatic tool calling, in which Claude writes code that invokes your tools within a code execution container. The Messages API offers it on:

- the Claude API
- Claude Platform on AWS
- Claude Models on Google Cloud (Anthropic managed)
- Microsoft Foundry (hosted on Anthropic)

The supported models are not identical across the four, so the founder checks platform and model together. Claude Sonnet 5.5 is supported on all of them, while Claude Mythos 5.2 is not listed on Claude Platform on AWS. Requests need the code execution tool, version `code_execution_20260120` or later.